**Can I sort on-device Claude Code sessions by user email and last update?**

*I'm sketching a simple table and would also love a column for whether each session is finished.*

Email and update time are available; the last column has no status field to draw on. For local sessions, which are those run on users' machines or in Claude add-ins, the Compliance API's list and retrieve endpoints return:

- the owner, as `user.id` and email address
- the organization and workspace
- `product_surface`
- `created_at` and `updated_at`

Local sessions carry no `status`. A status is part of the metadata for remote (cloud) sessions, so code that handles both families shouldn't require it on local records.